# Cutover runbook: switching off a legacy workspace key on Claude Platform

Use this checklist when a personal or service account key is replacing a workspace key, the legacy Developer API key type that is linked to no account.

**Before the cutover**

- [ ] Have the new key in hand. Keys are created on the API keys page in the Claude Console (`platform.claude.com/keys/api-keys`).
- [ ] Don't plan to fetch the secret by script. Organization admins can automate key management through Admin API endpoints such as List API Keys and Retrieve API Key, but those return only a partly hidden hint, never the secret.

**Deploy**

- [ ] Find every place where the integration reads the old key. The usual ones are the `ANTHROPIC_API_KEY` environment variable and a secrets manager entry.
- [ ] Put the new key there.
- [ ] If the new key is scoped to the organization, add the `anthropic-workspace-id` header to each Claude API request. Keep it off Admin API requests, which refuse it.

**Retire**

- [ ] Disable the workspace key on the API keys page. The Admin API now reports its `status` as `"inactive"`.
- [ ] Confirm that the integration's requests still succeed.
- [ ] Only after that check, delete the workspace key. It continues to appear in List API Keys with `status: "archived"`.

**Rollback**

Disabling comes first because it can be undone, while deletion is permanent. If requests fail after you disable the old key, **Re-enable** turns it back on. One exception applies: a key can't be re-enabled while **Allow creating new API keys** is turned off.